Chatbots are an example of where Sign in with Claude (beta) must not be started. The callback, the redirect that carries the one-time code, can't reach the device that started the sign-in. A related ban covers web pages: a page must not start sign-ins if it identifies a chatbot's or app's user from something that a person can forward, such as a token in the page's URL or a code from the chatbot or app.